An editor at a legal publishing house doubts that projects from short coding competitions ever hold much content or reach the public. Before a planning meeting, she wants one case with a stated size and some sign of outside attention.

Ilham Firdausi Putra of Pasal.id spoke about such a case at Code w/ Claude 2026 Tokyo. According to the description of that session, the Indonesian legal platform built with Claude Code at the Claude Code Hackathon went "from idea to 1M+ structured articles and national press coverage." The first result, more than one million structured articles, speaks to her question about volume. The second, coverage in the national press, speaks to her question about visibility. When she cites the case in the meeting, she should attribute both results to the session description, which also says a solo developer did the build in one week.